A company selling a tabletop-campaign writing assistant is planning customer billing links, and two questions come up at kickoff: what tells `auth.claude.com` which product is asking, and whose Anthropic account holds that information?

In Claude Platform OAuth, the answer is an OAuth app, the registration that identifies your product to `auth.claude.com`. It has a client ID, name, logo, homepage, and redirect URIs. The registration sits in your Claude organization, which is your company's organization account with Anthropic.

The game studios that buy the assistant have Claude organizations too, since each customer that links its organization for billing has one. The OAuth app stays in the vendor's organization. Its client ID is sent as `client_id` on every `POST` to the PAR, token, and revocation endpoints, even with a client assertion. Claude Platform OAuth is a Beta Service and might not be suitable for production use.